Nadia wrote a database migration with Claude Code in early February, parked the branch, and finally merged it on March 22. Her team's dashboard gives Claude Code no credit for that pull request, and she wonders why.

The cause is the time window in PR attribution, the matching that contribution metrics use to find code written with Claude Code in merged pull requests. Only sessions from 21 days before the merge date to 2 days after it count toward a PR. For a March 22 merge, that covers March 1 through March 24, so her February sessions fall outside it.

Contribution metrics are a public beta feature of the Claude Code analytics dashboard on Claude for Teams and Claude for Enterprise, for github.com repositories. They aren't available with Zero Data Retention or customer-managed encryption keys.